**I assumed matching on email is enough to find a returning Claude user in the connector flow, and that I can auto-create accounts otherwise. Correct?**

Not quite. In connector sign-up with Claude (beta), the lookup starts with `sub`, the person's identifier for your OAuth app, and only then tries the email address. A matching address can require the person to log in first.

Verification comes before any lookup. When the person returns from Claude's approval page, your authorization server finds Claude's saved request by your `state`, checks the callback's `iss`, exchanges the code, and validates the ID token.

Account creation isn't silent either. When you find no account, present your privacy policy and your own terms before you create one.